**Worked example: repeated and missing Zoom webhook events**

Consider the participant counter in the Node.js orchestrator from "Automatic Skill Chaining: REST API + Webhooks", a reference in the `general` skill of the Zoom plugin (`partner-built/zoom-plugin` in anthropics/knowledge-work-plugins). Its webhook handler updates a meeting's state like this:

```js
if (evt === 'meeting.started') state.status = 'in_progress';
if (evt === 'meeting.ended') state.status = 'ended';
if (evt === 'meeting.participant_joined') state.participants += 1;
if (evt === 'meeting.participant_left') state.participants = Math.max(0, state.participants - 1);
```

*Case one: the same event is processed twice.* If a single `meeting.participant_joined` event passes through this code two times, the counter rises by two for one person. The guide's idempotency rule prevents this by deduplicating events before they take effect. A processor can recognize a repeat by its `event_id`, or by the composite key (`event`, `event_ts`, `meeting_uuid`), which combines the event name, its timestamp and the meeting's identifier.

*Case two: an event never arrives.* Suppose the `meeting.ended` event is missed. The stored status stays at `in_progress`, and deduplication cannot help because there is nothing to compare. For this situation the guide prescribes reconciliation: a REST poll, run periodically, that repairs missed webhook events.

Idempotency and reconciliation are two of the four failure-handling minimums that the guide sets for any workflow combining Zoom REST calls with webhooks. The remaining two govern how failed REST calls are handled and how webhook events are ingested.